Renata, a VP of engineering, rolled out Claude Code to six teams last quarter. Her only evidence of whether anyone uses it is a monthly survey that half the developers skip, and the board wants to know whether the tool speeds up delivery.

Claude Code provides analytics dashboards for this question. They help an organization understand developer usage patterns, track adoption and contribution metrics, and measure how Claude Code affects engineering velocity. The address depends on the plan. On Claude for Teams or Claude for Enterprise, Renata opens claude.ai/analytics/claude-code, which Admins and Owners can view. An API customer who uses the Claude Console goes to platform.claude.com/claude-code instead. Contribution metrics, which show pull requests and lines of code shipped with Claude Code assistance, are in public beta, are available only on Teams and Enterprise plans, and need a connected GitHub organization.